**Shortest TypeScript to dump just the generated text from a finished Claude batch, skipping the failures?**

Loop over the Message Batches API results with `for await`, keep the items whose `result.result.type` is `"succeeded"`, and print the text blocks. A successful result carries a message whose `content` is a list of blocks, so check `block.type === "text"` before reading `block.text`. Here `client` is an `Anthropic` client from `@anthropic-ai/sdk` and `messageBatch` is the batch that you created:

```typescript
for await (const result of await client.messages.batches.results(messageBatch.id)) {
  if (result.result.type === "succeeded") {
    for (const block of result.result.message.content) {
      if (block.type === "text") console.log(block.text);
    }
  }
}
```

This silently skips `"errored"`, `"canceled"` and `"expired"` results. Add `result.custom_id` to the log line to see which request produced each text.